Dust's Deep Research agents are workflows orchestrated by Claude on the Dust agent platform. They coordinate sub-agents across data warehouses, the web and internal sources, and they run for ten minutes or more to produce a single synthesized report. Such workflows were not practical before agents gained more autonomy. The longer runtime came with a trade-off, which was increased token consumption.